A comic-book lettering tool has a new Claude Platform workspace and a verified Google Cloud KMS key, but nothing links the two yet. Its developer, an Organization Admin, wants the workspace to start using the key.

The missing step is attaching the customer-managed encryption key (CMEK) on the Claude Console's Data retention page:

1. Choose the workspace in the dropdown menu at the top of the page.
2. Select the key under **Encryption key** and click **Save**.
3. Select the checkbox that says you have read the CMEK documentation, and click **Confirm**.

The message **Workspace settings updated.** follows. This attachment is permanent, so check both the workspace and the key first. The key can't be removed or replaced, and if it's deleted, Anthropic can't recover the data it protects. The workspace must retain data, and existing data stays under Anthropic's key.